**A minimal script that shows how a streamed greeting ends**

To see a stop reason appear during streaming, a short "Hello!" request to `claude-opus-5-6` through the Anthropic Python SDK is enough. Two checks guard the print statement: one selects the right event type, and the other ignores an empty value.

```python
client = anthropic.Anthropic()

with client.messages.stream(
    model="claude-opus-5-6",
    max_tokens=1024,
    messages=[{"role": "user", "content": "Hello!"}],
) as stream:
    for event in stream:
        if event.type == "message_delta":
            stop_reason = event.delta.stop_reason
            if stop_reason:
                print(stop_reason)
```

The attribute that supplies the printed value is `event.delta.stop_reason`, which the Claude Messages API fills in on the `message_delta` event.